Server-managed settings (defined in the Claude Enterprise admin console) and endpoint-managed settings (deployed to devices by IT) are the two channels for Claude Code managed settings. They share the highest-priority tier and use one JSON format, yet they don't merge. The first to deliver a non-empty configuration wins, and server-managed settings are checked first. If they deliver any keys at all, Claude Code ignores the endpoint-managed settings entirely. To see which managed source is active, run:

```text
/status
```